**Q: How does the claude-automation-recommender skill connect what it sees in my project to an official skill?**

Its skills reference file, in the claude-code-setup plugin of anthropics/claude-plugins-official, includes a quick-reference table. Each row pairs a codebase signal, meaning a trait of the project or the work done in it, with a Claude Code skill and the official plugin that supplies it.

| Codebase signal | Skill | Plugin |
|---|---|---|
| Building plugins | skill-development | plugin-dev |
| Git commits | commit | commit-commands |
| React/Vue/Angular | frontend-design | frontend-design |
| Automation rules | writing-rules | hookify |
| Feature planning | feature-dev | feature-dev |

A Vue project, for instance, maps to the frontend-design skill from the plugin of the same name.